**`name-word-word` session names in Claude Code**

A `name-word-word` name is the variant that Claude Code assigns when the name chosen for a session is already taken. Claude Code 2.1.232 (August 13, 2026) introduced it so that interactive sessions on one machine keep unique names. It applies both when starting a session and when renaming one, if another live session already uses that name, and Claude Code tells the user about the change.